"Why does the helper go silent whenever I ask for a new shift plan?" a warehouse manager asked. The helper is a C# application on the Claude Messages API, and its scheduling solver needs five minutes. During that time Claude receives none of the turn's tool results.

Async tools remove the silence. The application answers the solver call immediately with a running `tool_result` and delivers the finished plan later in another `tool_result` for the same call. It also declares the wait tool, which Claude calls when it has nothing else to do or say; the application holds that call. The C# SDK spells the three pieces this way:

```csharp
AnthropicClient client = new() { MaxRetries = 10 };

// an entry in the List<ToolUnion>
new WaitTool20261101 { MaxWaitSeconds = 600 }

// on the ToolResultBlockParam
Status = ToolResultBlockParamStatus.Running
```

The retries guard against a short API overload ending the loop mid-run. A block with `status` can't also have `is_error`.